**Certificates on the tunnel's page after a token is revoked**

**Certificates**, on the claude.ai page of a Claude Enterprise MCP tunnel, is the list an Owner checks once a setup token has been revoked. Revoking the token doesn't remove a certificate authority (CA) that the token added, so such a CA remains on the tunnel. The Owner therefore compares the list with the CA fingerprints that the engineer printed from the installs. If your network uses a forward proxy, don't expect that proxy's CA to be among them.